A designer who codes wants proof that her Claude Code mod steps aside and lets Claude Code's own drawing show when the mod has nothing to display. She has been checking by eye in live sessions.

A test run with `claude plugin test` can check it. Her `ui.render` hook steps aside by returning `next(e)`. A stub, a function registered with `on` that answers in Claude Code's place, chooses what `next(e)` returns by giving back an element as plain data:

```typescript
on('ui.render', () => ({ type: 'Text', props: {}, children: ['drawn by Claude Code'] }))
```

Where the site can draw that element, `ui.find({ type: 'Text' })` returns it when the hook returned `next(e)`. On Claude Code v2.1.323 or later, for the band, she passes her mod's name as the second argument to `on`, or the stub doesn't answer her `next(e)`:

```typescript
on('ui.render', { plugin: 'my-mod' }, () => ({ type: 'Text', props: {}, children: ['drawn by Claude Code'] }))
```